An online marketplace for used bicycles wants two assistants: one that helps buyers shop and one for the shops that sell there. The lead developer would like working foundations to build from, and her team has not yet settled how much infrastructure it wants to run.

Anthropic's commerce agent guide for Claude Platform fits. It covers building shopping agents and merchant agents from an open-source blueprint, so both sides of the marketplace are addressed. The blueprint runs on all three paths for building with Claude. With the Messages API, her team writes the agent loop and runs its own tools and infrastructure. The Claude Agent SDK provides the loop and tool execution in a process the team operates. Claude Managed Agents has Anthropic host the loop, tool execution, and runtime. Whichever path she picks, the blueprint runs on it.